**The 24-hour token for continuing a stopped turn**

Twenty-four hours is the window for sending back the token that continues a stopped turn in the beta Claude Messages API. The value has to be saved and returned exactly as received. It may be much bigger than everything else in the response, and neither its size nor its encoding is fixed. The continuing request ends `messages` with an `assistant` message containing the earlier response's content and sets `resumption` to `{"type": "enabled", "token": "..."}`. This token comes from a `stop_details.resumption` object whose `type` is `available` (`BetaResumptionAvailable`).